# How to attach a wrapper script to a Claude Code self-hosted runner

These steps apply to Claude Code self-hosted environments, a public beta on Team and Enterprise plans. They assume that you already have a working runner, the process that executes cloud sessions on your infrastructure.

**1. Write the script.** Put it on the runner host, which is Linux or macOS, as an executable file. Do the per-session setup first, then hand control to Claude Code on the last line:

```bash
#!/bin/sh
# per-session setup goes here
exec "$CLAUDE_RUNNER_CLAUDE_BIN" "$@"
```

The runner sets `CLAUDE_RUNNER_CLAUDE_BIN` to the absolute path of its own Claude Code binary, so the script needs no hardcoded install path. Ending with `exec` lets signals and exit codes propagate correctly.

**2. Point the runner at it.** Pass `--exec-path` at startup, or set `SELF_HOSTED_RUNNER_EXEC_PATH`. Replace `<writable-dir>` with your base directory:

```bash
claude self-hosted-runner --environment-secret-file /etc/claude/environment-secret --base-dir '<writable-dir>' --exec-path /etc/claude/session-wrapper.sh
```

**3. Expect the wrapper to run again.** The runner launches the wrapper in place of the Claude Code binary every time it starts a session. A session that resumes or is requeued counts as a start, so the setup lines run on those occasions too.

**4. Watch the vocabulary.** The CLI flag and env var names use the word `environment`, as in `--environment-secret-file`. If you later add lifecycle hooks, a few of their environment variables still use `pool`, for example `CLAUDE_RUNNER_POOL_ID`.